An integration that forces a report's shape by seeding Claude's reply with an opening tag such as `<report>` depends on the model accepting developer-written text in the `Assistant` turn. That technique is called prefilling, and it is unavailable on Claude Mythos Preview and on every model from Claude 4.6 onward. For those models, the developer moves the format rules into system prompt instructions, or adopts structured outputs (schema-following JSON) if the chosen model supports that feature.